**Compliance API delete calls: final, but not exhaustive**

The delete calls in the Claude Compliance API let a Claude Enterprise organization remove claude.ai chats, files, project documents, and entire projects. Once one of them succeeds, the result is permanent, and the API offers no recovery window in which to reverse it. Success also doesn't prove that everything related is gone. For example, deleting a chat leaves the code artifacts that Claude created in it, which need the separate Delete code artifact endpoint. Deleting a classic project (a bundle of chats) leaves its Cowork scheduled tasks.